The worker's `bash` in a self-hosted Claude Managed Agents sandbox reads a terminal description file called `d/dumb`, and its location depends on the base image. Alpine with `bash` installed keeps it under `/etc/terminfo`. Bases like Debian and Ubuntu keep it under either `/lib/terminfo` or `/usr/share/terminfo`. A Dockerfile check makes the image build stop if the file isn't found. On a base that holds it in `/lib/terminfo`, the lines read:

```dockerfile
ENV INPUTRC=/etc/inputrc TERMINFO=/lib/terminfo HISTFILE=/dev/null
RUN test -r /lib/terminfo/d/dumb
```

The directory in the check has to match the value of `TERMINFO`.